To log why an automatic summary was withheld, a developer needs the policy category behind the block. In the Claude Messages API's beta threshold compaction (header `compact-2026-01-12`, edit `compact_20260112`, with `pause_after_compaction` set), safeguards can block the summary, and the stop reason then reads `refusal` in place of `compaction`. No summary exists in that case, so the conversation continues from the original messages. A category is not always supplied, so logging code should allow for its absence. When present, it is in `stop_details`: read `StopDetails` from Go or C#, and `stopDetails` from PHP or Java.